A `fallback_message` entry in a refused response means that a fallback model ran and also declined. It is the most likely explanation when server-side fallback, the Claude API beta (`server-side-fallback-2026-07-01`) that hands refused requests to another model, still ends in a refusal. The fix is to rephrase the request. To confirm this cause or find a different one, read `stop_details` and `usage.iterations` in the response.